**We collect telemetry from Claude Code. How do we tell which API requests came from a subagent, and which agent was its parent?**

Claude Code 2.1.139 (May 11, 2026) added identifiers in two places. API requests made by subagents began carrying these headers:

- `x-claude-code-agent-id`
- `x-claude-code-parent-agent-id`

In OpenTelemetry (OTEL), the `claude_code.llm_request` spans gained two attributes, `agent_id` and `parent_agent_id`. Use the headers if you inspect the API requests themselves, and the span attributes if you work from traces. A later release, 2.1.145 (May 19, 2026), added the same two attributes to `claude_code.tool` spans.